`'irm' is not recognized` is the error that appears when Claude Code's PowerShell install command is typed into CMD on Windows. There are two ways forward. The first is to search for "PowerShell" in the Start menu, open it, and run the original command there:

```powershell
irm https://claude.ai/install.ps1 | iex
```

The second is to keep the CMD window and switch to the installer written for it:

```batch
curl -fsSL https://claude.ai/install.cmd -o install.cmd && install.cmd && del install.cmd
```